`/ip-clause-review`, an ip-legal skill in Anthropic's claude-for-legal repository, includes patent indemnity exclusions in its list of jurisdiction-specific issues to flag. According to the skill, three exclusions are standard in the US: combinations, modifications and user supply of accused features. It adds that the interaction of these exclusions with EU patent law and the UPC (Unified Patent Court) is still developing.